**Can I shrink a long agent transcript without rewriting the conversation?**

*My coding agent on the Claude API reads files and runs tests for hours. The early outputs are obsolete, but I want the turns themselves left in place.*

Context editing, a beta feature, fits that case. As a long-running agent accumulates turns, it clears stale tool results and thinking blocks from the transcript. The conversation structure is preserved, so the transcript gets leaner while keeping its shape. Cleared content is removed, not replaced with a summary, so use it when those old outputs are no longer relevant. One caution applies to Claude Opus 5.6 and Claude Sonnet 5.6: they get no warning before tool results are cleared, so test that they save what they need to memory in time.